**A teammate set `model.speed` to `"fast"` on our Claude Managed Agents agent. I assumed fast mode's higher prices were only a Messages API thing. Am I wrong?**

Yes, fast mode pricing carries over. In Claude Managed Agents, fast mode premium pricing applies when an agent's `model.speed` is set to `"fast"`, so sessions running your teammate's agent fall under the premium pricing.

Some Messages API pricing modifiers reach Managed Agents sessions and others don't. Fast mode premium pricing, the prompt caching multipliers and the 1.1x data residency multiplier all apply. The Batch API discount does not. When you review an agent's cost, check its `model.speed` value along with the model it uses. On Amazon Bedrock, AWS bills sessions and Anthropic's Managed Agents rates don't apply.